**Why MCP tool calls wait for approval**

An agent connected to a Model Context Protocol (MCP) server needs the user's approval before every tool call unless the developer has configured otherwise. The setting that controls this is `permission_policy`. When none is given, the `mcp_toolset` entry in Claude Managed Agents (beta) falls back to the policy named `always_ask`. This default does not describe Amazon Bedrock, where the default permission policy differs.